Each morning a developer opens the AWS console, creates a new key and copies it into a job that writes sports recaps with Claude in Amazon Bedrock (`bedrock-mantle`). The key is a short-term bearer token, which AWS calls an Amazon Bedrock API key, and it lasts no more than 12 hours. The chore needs to be automated.

There are two ways to generate tokens. The Amazon Bedrock console produces both types, short-term and long-term. Short-term tokens have an additional route: one of AWS's token generator libraries, which lets the job obtain its token in code.

Switching to a long-term token is a poor fix here, as AWS recommends those only for exploration. A generator library addresses the daily copying while keeping the token short-term. Instructions are under API keys in the Amazon Bedrock User Guide, at `https://docs.aws.amazon.com/bedrock/latest/userguide/api-keys.html`.